**`CLAUDE_CODE_DISABLE_FILE_CHECKPOINTING`**

The environment variable `CLAUDE_CODE_DISABLE_FILE_CHECKPOINTING` turns off file checkpointing in Claude Code for one session. File checkpointing means the snapshots of Claude's file edits that `/rewind` restores from. The variable is the per-session override for the `fileCheckpointingEnabled` setting. Off wins between the two: whichever one turns checkpointing off, the other can't turn it back on. For example, `"fileCheckpointingEnabled": true` doesn't restore snapshots while the variable has disabled them.